**Four starting points for reaching Voyage AI models**

Anthropic has no embedding model of its own, and Voyage AI by MongoDB is one provider that Claude developers can use for embeddings, the numerical vectors that represent text. The right first step depends on what a developer already has.

*Dana writes Python and just received a model API key from MongoDB Atlas.* She can use the official `voyageai` package, provided that the installed release is 0.3.7 or later. That is the minimum version for Atlas keys.

*Ravi has the same kind of key and a TypeScript codebase.* Voyage AI publishes an official TypeScript client. For an Atlas key, Ravi sets the client's `environment` option to `https://ai.mongodb.com/v1`. He could also skip client libraries and send HTTP requests to the Atlas Embedding and Reranking API, which is the third interface next to Python and TypeScript.

*Lena's Atlas key is scoped to a geography.* Atlas model API keys generally work with `ai.mongodb.com`, and hers is the exception. A geography-scoped key uses the endpoint that belongs to its geography.

*Omar maintains an application whose key came from the Voyage AI platform.* His key is not an Atlas model API key. MongoDB covers his case in the guide titled "Migrate your applications to use the Atlas Embedding and Reranking API".

Any of the four may also ask whether the models can be obtained through AWS. They can: Voyage AI models appear on AWS Marketplace under MongoDB's seller profile, and the MongoDB documentation gives the deployment instructions in "Deploy Voyage AI models using AWS Marketplace".